**`rbac_role_id` path parameter (Get RBAC Role, Claude API beta)**

`rbac_role_id` is the only path parameter of the Claude API's Get RBAC Role endpoint. It is a string, and its value is the ID of the RBAC (role-based access control) Role to retrieve. It appears as the final segment of the URL path:

```
GET /v1/organizations/rbac_roles/{rbac_role_id}
```

The endpoint is in beta and belongs to the RBAC Roles API, which only Claude Enterprise organizations can use.